Beatriz leads a web agency whose developers use Opus 4.8 in Claude Code with fast mode on for the extra speed. Planning work for December 2026, she asks whether that setup will still function.

The Claude Code 2.1.316 changelog says it will not. It deprecated fast mode for Opus 4.8 as of October 30, 2026, and states that it will be removed on November 30, 2026. After removal, fast mode requests on Opus 4.8 return an error. They do not fall back to standard Opus 4.8, so her developers would get failed requests instead of slower ones.

The changelog's instruction is to migrate to Opus 5.5 to keep the speedup. Beatriz therefore schedules the move from Opus 4.8 to Opus 5.5 before November 30, 2026.